**How do I check that my setup handles P-384 certificates for the Claude API?**

*Is there a way to find out ahead of time whether our HTTP client will cope with the Claude API's move to P-384 certificate keys?*

Send a request to `https://code.claude.com/docs`, a URL that uses P-384. Make the request with the same client, the same proxy, and the same TLS settings you use for Claude, so that the test reflects your real connection path. If the handshake fails with an error such as `wrong curve`, there are two fixes. The recommended one is enabling TLS 1.3. The other is enabling the P-384 curve, named `secp384r1`. Behind a proxy or gateway, apply the fix to its outgoing connections.